When a player asks a chess tutor to stop giving hints, the app rebuilds its top-level `system` prompt with a new rule and resends the chat to Claude Opus 5.5. The tutor's earlier analysis of the game is lost from then on.

Claude Opus 5.5 uses preserved thinking. Each `thinking` block's `signature` records the top-level `system` prompt, so a re-rendered prompt counts as an edit: the reasoning is dropped (`drop_block`) or the request fails (`error`).

The Claude API offers mid-conversation system messages for changing instructions partway through. The app leaves the original prompt exactly as sent and appends the no-hints rule as a message with `role: "system"`; `clear_at` belongs to the same feature. The app should not inject the rule and strip it out itself later, because that also rewrites an earlier turn.